A deployment file, `deployments/<name>.md`, joins the agent and environment files in one `ant apply` command, because a scheduled Claude Managed Agents deployment (beta) is part of setup.

```sh
ant apply agents/<name>.md environments/<name>.yaml deployments/<name>.md
```

It refers to the agent and environment by path, or to a reused environment by its `env_...` ID. The frontmatter carries `schedule`, `async_tools` and the other create-body fields. A Markdown body becomes a `user.message` kickoff. For an Outcome kickoff, `initial_events` goes in the frontmatter and the body stays empty. The two are never combined.